**Is there a way to flag a questionable variant in the hillclimb report without losing its numbers?**

Give the variant a `suspicious.note` in `state.json` (hillclimb schema v2). The renderer marks that variant in `report.html` with a WARNING badge, and hovering over the badge reveals the note's text. The flag does not filter anything: the variant remains in the tables and in the charts, so readers can compare its scores with the others while seeing your caveat. That also means the note is the wrong tool if the goal is to hide a variant, because it does not exclude anything.